**My session dropped halfway through building a VillageSQL extension with Claude. I assume I have to start over at Phase 0?**

You don't. The vsql-extension-builder skill in the VillageSQL Skills plugin lets you continue after a session interruption by saying `resume`, which works at any point. The workflow then picks up from the last completed gate. Gates are the quality checkpoints in the skill's 7-phase workflow for building extensions for VillageSQL (MySQL with extensions), so the restart point is the most recent gate that was completed, which may be earlier than the exact moment the session broke off.